Refusal billing in Resumable Messages (beta on the Claude API) has a specific rule for a resuming request that is refused after replay of the incomplete block has begun. The incomplete block is the one left unfinished at the pause. In that case the charge covers the input of the request plus any new output. The rates used are those for a refusal partway through the response, and the refusal category does not change which rates apply.